**When dynamic workflows fit**

Dynamic workflows in Claude Managed Agents (beta) let an agent start a background run in which many agents work in phases. They suit every agent that uses other agents, and any job made of many pieces: reviewing hundreds of documents, cross-checking many sources, or repeating one step across many items. A roster, the list of agents a coordinator delegates to, must work in batches when the pieces outnumber what it can run at once. A workflow run finishes them without batching.